**Worked example: a SHORT siege tail that does not hold**

Suppose a `/math-proof:siege` run (math-proof plugin, Claude Code) raised its goal during the rounds, so the run directory DIR contains result-so-far.md, a copy of the earlier goal's proof. The run then takes the SHORT proof tail: draft, a wave containing only the checking query DIR/r3_verify.md, and finalize.

The first finalize reply begins "MAIN CLAIM: NOT PROVED". The skill reads this as the certified chain failing to survive the verify query, and it looks at that line before running the stand-alone grep check. The session notes "tail: short, then full" in state.md, renames r3_verify.md to r3_verify.first.md and r3_verify.answer.md to r3_verify.first.answer.md, and reruns select, commit wave and finalize as a FULL tail would. The fallback is now spent. Even if the second reply opens with the same words, finalize is carried to the end.

Next the session greps the new proof.md for run-file references. Say it finds `ledger.md`. A referee cannot open that file, so the finalize judge is launched once more to put every argument in full inside proof.md. The session writes "standalone-check: resent" in state.md and accepts the result without grepping again.

State.md is set to "phase: finished". The skill has Claude report where proof.md is, the number of rounds and why the loop ended, how many worker queries ran, were answered and ended partial, that the goal was raised, and the judge's Status paragraph, quoted. Claude also says that result-so-far.md holds the earlier result as the worker wrote it, checked only as far as the goal-change line recorded, and that proof.md and its Status section supersede it. The skill tells Claude not to restate or assess the mathematics.